A computer science student building an issue tracker wants users to type a query that combines a status, a date and a few logical operators, and get the matching issues back. The Canopy build plan, a specification for a JIRA-like app in Anthropic's archived `riv2025-long-horizon-coding-agent-demo` repository, describes how its JQL-like filter queries should be parsed.

The work happens in three steps. The query string is tokenized, the tokens are parsed into an abstract syntax tree (AST), and the AST is evaluated against issue objects. The parser has to handle field comparisons, AND/OR/NOT and parentheses. Dates come in two forms: relative ones such as `-7d` and `today`, and absolute ones.

The plan leaves the implementation open, suggesting either a parsing library or a simple recursive descent parser.